On a single Linux box, a craft brewery runs the containers that let Claude check tank readings, plus a scheduled job someone added long ago. To retire this Docker Compose install of an MCP tunnel stack in Claude Enterprise, go to the deployment directory, stop the tunnel client and remove the containers:

```bash
docker compose stop tunnel-client && docker compose down
```

If that scheduled job is this install's daily renewal, take it off the host's schedule. Next, run `docker compose ls -a`. Any other projects it lists from the same directory need the stop command too, with `-p <name>` placed after each of the two `docker compose` calls:

```bash
docker compose -p <name> stop tunnel-client && docker compose -p <name> down
```

Repeat this for every install of the stack.